Step 2 of the clinical-trial-protocol Claude Code skill in Anthropic's anthropics/healthcare repository puts regulatory identifiers on the protocol title page according to the kind of trial. Drugs get an IND number, devices get an IDE number, and international trials get a EudraCT number. Items not yet determined are filled with [TBD] placeholder text. The label formats are:

```
**IND NUMBER:** [TBD or if known]
**IDE NUMBER:** [TBD or if known]
**EudraCT NUMBER:** [TBD or if applicable]
```